A freelance developer hears from a client that the Pine Labs plugin for Claude is "just for finance reports". He is about to build the client's checkout and wonders whether any of its tools relate to code.

Pine Labs Payments Assistant lists 13 tools in total. Besides the tools for payments data, the list includes these four:

```
detect_stack
integrate_pinelabs_checkout
get_api_documentation
list_plural_apis
```

The plugin does serve developers integrating Pine Labs. It generates checkout integration code for Django, Flask, FastAPI, Express, Next.js or Gin, and it pulls the right API reference from the live OpenAPI specs. Its integration tools read a project's dependency files to detect the stack, and the code they generate is for him to review before applying.